**A nightly C# job that classifies support tickets started failing with 400s after I pointed it at Claude Sonnet 5.6. It turns thinking off to stay quick. What changed?**

Claude Sonnet 5.6 has no off switch for thinking, and neither do Claude Opus 5.6 or Claude Opus 5.5. On these three models the Claude API answers `ThinkingConfigDisabled` with a 400 whatever effort level accompanies it. Swapping in a small token budget fails too, because a thinking budget also returns a 400.

Remove the disabling config from your Anthropic C# SDK request and use `OutputConfig.Effort`, the setting that governs how deeply these models think. When you leave it alone, all three run at `medium`, so that is the baseline you adjust from for the ticket job.